Having planned a new helper for catalog records, a librarian named Odile is about to make the folders by hand. She isn't sure she will get the layout right.

The helper is a skill, a folder containing a SKILL.md file and optional resources for Claude. Step 3 of the skill-creator guide, found in the plugin-dev plugin of anthropics/claude-plugins-official, says to always run the `init_skill.py` script when creating a new skill from scratch:

```bash
scripts/init_skill.py <skill-name> --path <output-directory>
```

Odile substitutes her skill's name and the directory where it should be created. The guide's reason is that the script generates a template skill directory that automatically includes everything a skill requires, making creation more efficient and reliable. The step is skipped only if the skill already exists and needs iteration or packaging. Odile's is brand new, so she runs it.